Swimmers at a community pool are getting wrong lane assignments from a scheduled agent that is still at work. The person on duty needs a checklist. For Claude Managed Agents (beta), the order is:

1. Send the `user.interrupt` event by itself.
2. Because the agent is scheduled, pause its deployment so that no new scheduled run starts. Archiving the deployment ends the schedule permanently.
3. If a key might be exposed, rotate it at the service that issued it.
4. If workflow runs are open, send a `user.message` asking the agent to stop them, since an interrupt ends no run.
5. Wait for the session to go `idle`.
6. Archive the session to keep its history, or delete it when the history is no longer needed.

Step 5 cannot be skipped, because a running session cannot be archived or deleted. Lane changes already made are not undone.